Entry order under `metrics` in `.claude/hillclimb/<flow>/_state.json` selects the headline metric for an eval built with `/claude-api build-eval`, the workflow for measuring a Claude-powered app. The report takes the first entry that has `kind: "binary"`. When no entry is binary, it takes the first entry in the list. Since position decides the outcome, the metric that matters most belongs at the top, ahead of something like a format check whose score stays constant.